**Why a running session ignores an advisor change**

A developer who switches an agent's advisor to a different model may notice that an in-progress session keeps consulting the old one. That is expected in Claude Managed Agents, the beta behind `managed-agents-2026-04-01`. To use the new model for consultations, the developer has to create a new session after updating the agent. The cause is that the roster's advisor entry, which names the model the agent consults, is fixed for each session at the moment of its creation.